**Labeling Zoom transcript text as positive, neutral or negative**

Getting a positive, neutral or negative reading of Zoom transcript text takes a call to a sentiment API, and a code comment in the Zoom plugin's RTMS skill notes that any such API will do (OpenAI, HuggingFace, etc.). The version shown uses OpenAI: a POST to `https://api.openai.com/v1/chat/completions` with a Bearer `OPENAI_API_KEY` header, the model `gpt-3.5-turbo`, and one user message carrying the prompt below. The value handed back is `data.choices[0].message.content` from the parsed JSON response. This logic lives in the function `analyzeSentiment(text)` of the skill's real-time sentiment example.

```javascript
model: 'gpt-3.5-turbo',
messages: [{
  role: 'user',
  content: `Analyze sentiment (positive/neutral/negative): "${text}"`
}]
```